**Q: I pulled our October 1 Claude token usage a few days later, assuming it was final by then. When I ran the query again, the numbers had changed. When do they settle?**

They settle later than you assumed. Data from `GET /v1/organizations/analytics/usage`, the Claude API's beta Get Token Usage By Dimension endpoint, is typically refreshed every 4 hours. Values can be revised as late events arrive and reconciliation runs, until about 7 days after the end of the calendar month in which the usage falls.

The window is measured from the month's end, not from the date of the usage. Values for October 1 can therefore change until about November 7. If you store monthly figures, fetch them again after that point. The response's `data_refreshed_at` timestamp shows which export a given result came from.